**I figured that disabling the MCP connector for our organization would kill any sessions already in progress. Mine is still responding, but it logs errors on every turn. Is that a bug?**

That's the expected behavior. When an organization admin turns off the Model Context Protocol (MCP) connector in the Claude Console, existing Claude Managed Agents (beta) sessions keep running, minus their MCP tools.

The repeated errors come from the same setting. As each turn begins, the session emits one `mcp_connection_failed_error` for every MCP server, so a session with two servers produces two of them per turn. This error type also covers unreachable servers, so seeing it doesn't necessarily mean a server is down. The Console setting doesn't exist on Amazon Bedrock.